Pasted or attached images can still be on the machine after you clear a project's Claude Code state. They are stored in Claude Code's temp directory, along with the scratchpad, a directory each session gets for Claude's temporary files. The images go away when their age passes `cleanupPeriodDays` and Claude Code's retention sweep deletes them. Because of that temp location, neither the images nor the scratchpads are among the things removed by `claude purge`.